**How Claude Code identifies claude.ai-synced plugins in telemetry**

Plugins that reach Claude Code by syncing from claude.ai get a hashed identifier in OpenTelemetry events. Claude Code builds it by combining the plugin's name with the marketplace name claude.ai reports for it, falling back to the word `synced` otherwise. Versions before v2.1.246 left the claude.ai-reported marketplace name out of the computation, which matters when comparing records from older and newer clients. The identifier is the `plugin_id_hash` attribute on `claude_code.plugin_loaded`, the event logged per enabled plugin at session start.